**Who stops the money from moving?**

Money that needs sign-off should be stopped by the program that moves it. A design in which Claude reads a result saying "not approved yet" and is trusted to hold off puts the control in the wrong place, and the same holds for deploys and refunds that wait on a check. With async tools, the Claude Messages API feature that returns a tool's result after an initial `status: "running"` answer, developers write the gate into their own code.